**Q: My impression was that the Claude add-in only deals with formulas and values, so pivot tables and dropdowns are still manual work. Is that right?**

That impression is too narrow. Claude for Excel performs several native Excel operations, and you get them by asking directly. It can sort data, filter it, edit pivot tables, apply conditional formatting, and create data validation dropdowns. A request such as "Sort this table by region and add a dropdown for status" uses two of those at once.

Two capabilities remain unsupported in Claude for Excel: data tables, and macros and VBA operations. The add-in is generally available on Pro, Max, Team, and Enterprise plans.